The manager of an online second-hand furniture marketplace has a written rulebook for what sellers may post. Moderators read it differently, and when a seller asks why a listing was rejected, nobody can point to the exact reason.

The Claude Cookbooks guide "Content Policy Enforcement with Claude", in the `capabilities` directory of anthropics/claude-cookbooks, turns a written content policy into rules a program can enforce. In the guide's design, Claude has two jobs: it compiles the policy prose into validated JSON rules, and it extracts typed fields from each piece of content, both text and images. The verdict itself is produced by a deterministic rule engine, one that gives the same result for the same input, and it comes with a full audit trail.

The guide covers three kinds of content: ad creatives, marketplace listings like hers, and community content.